System messages have content constants of their own in Claude API Ruby SDK v2 (API version `2026-10-21`): `SystemMessageParam::Content` and, in beta, `BetaSystemMessageParam::Content`. For other messages, code that named `MessageParam::Content` now names `MessageContentParam`, and `BetaMessageParam::Content` gives way to `BetaMessageContentParam`. The `ClearAt` constant left `BetaMessageParam` and is now `BetaSystemMessageParam::ClearAt`. Look under `Anthropic::Beta` for any name starting with `Beta` and under `Anthropic` for the others. References to the `Role` enum modules need no edit, because those modules remain.